**Update Google-Managed Project Data Controls**

Update Google-Managed Project Data Controls is a beta Claude API endpoint that changes a Google Cloud project's data controls:

```
POST /v1/organizations/providers/google/projects/{project_number}/data_controls
```

It can turn a control on or off, and it can change the encryption key or storage bucket that is set for a region. The update is partial: any control or region that the request leaves out stays as it is.